### What `claude --debug` logs about workspace trust

Running `claude --debug` reveals when Claude Code has skipped the custom status line, the bar filled by the shell command in the `statusLine` setting, because the workspace is not yet trusted. As long as the workspace trust dialog has not been accepted, the debug log contains this message:

```text
Status line command skipped: workspace trust not accepted
```

To enable the status line after seeing it, restart Claude Code and accept the trust dialog.